**GitHub installs, error details and shims in anthropic-sdk-typescript**

Installing Anthropic's TypeScript SDK straight from GitHub was allowed from 2023-11-21, with version 0.10.0. About six weeks earlier, on 2023-10-11, error messages started to include the status code, the package began exporting a root error type, and the client accepted a manual import of either node or web shims. Those three changes were part of version 0.6.5.